`/ralph-loop` is the command of the Ralph Loop plugin that starts a Ralph loop in the current Claude Code session, meaning that the same prompt is fed back to Claude each time it tries to exit. The syntax is:

```bash
/ralph-loop "<prompt>" --max-iterations <n> --completion-promise "<text>"
```

It has two options. `--max-iterations <n>` stops the loop after N iterations, and its default is unlimited. `--completion-promise <text>` sets the phrase that signals completion.